Before any `eas simulator:*` command is run, the Expo plugin for Claude has a skill that says it should be read first, since it holds the current syntax for those commands. Its purpose is running and controlling a user's app on an iOS or Android simulator hosted remotely on the paid EAS cloud. That skill is `eas-simulator`.